**Q: We're sizing up Claude for Manufacturing for our plant. Which systems does it actually talk to, and what is each one for?**

The Claude for Manufacturing plugin works with four connectors once they are connected. Microsoft 365 supplies documents, mail and the export landing folder, which is where scheduled file exports arrive. Oracle NetSuite and Infor M3 are the two options for ERP records, and a plant connects one of them. Autodesk Fusion covers CAD and CAM.

Installing the plugin isn't enough to make them live, since each of the four has to be connected first. Eleven of the plugin's twelve skills still work with no connectors, running on a folder of exported CSV files.